**Signing in to Claude Code with API billing, SSO or a pre-filled email**

To pay for Claude Code by API usage rather than through a Claude subscription, sign in with Anthropic Console by adding `--console` to `claude auth login`:

```bash
claude auth login --console
```

Forcing single sign-on calls for `--sso` on that command, and `--email` fills in the address ahead of time. One exception applies: where managed settings demand a Claude apps gateway sign-in, the command runs flagless in a terminal and needs v2.1.316 or later. Leaving the Anthropic account is done with `claude auth logout`.